**Q: Which answers go in the shared claude-for-legal company profile, and which stay with each plugin?**

The `cold-start-interview` skill of Anthropic's privacy-legal plugin draws the line this way. The shared profile, stored at `~/.claude/plugins/config/claude-for-legal/company-profile.md`, holds company-level answers: practice setting, company name, industry, what the company sells, size, jurisdictions, regulators, risk appetite and escalation names. If the profile already exists, those questions should not be asked again. Questions specific to a plugin stay with that plugin, and the skill's examples of these are playbook positions, review framework, house style and supervision model.